Parallel workflows distribute independent tasks across multiple AI agents at the same time, with the results merged or processed concurrently. Anthropic's "Building Effective AI Agents" guide describes the pattern in its chapter on common architecture patterns. The guide says that it excels when tasks require diverse perspectives or specializations, and that it enables significant speed improvements through concurrent processing.